The MRPeasy plugin for Claude reads several kinds of records from a connected account in MRPeasy, a manufacturing ERP system. Its listing names customer orders, inventory and low stock, purchase orders, manufacturing orders, BOMs (bills of materials) and routings, shipments, invoices and reports. For every one of these areas the access is read-only.